**`BetaManagedAgentsSessionMultiagentWorkflowsEnabled`**

`BetaManagedAgentsSessionMultiagentWorkflowsEnabled` is the variant in the Claude Managed Agents beta Sessions API meaning that the agent can start workflow runs. Its `inline_agents` field states whether a run's plan can define inline agents, which are not saved. Its `predefined_agents` field contains the full `agent` definitions of the predefined agents, the saved agents that a run's plan can use.

```
type: "enabled"
inline_agents: BetaManagedAgentsMultiagentInlineAgents
predefined_agents: array of BetaManagedAgentsSessionThreadAgent
```